`Environments.Delete` comes with a precondition in Claude Managed Agents (beta): no session may reference the environment being removed. Sessions reference an environment through the `EnvironmentID` given when they are created. In the Anthropic Go SDK the method hangs off `client.Beta`, and its arguments are a context, the environment ID and an empty `anthropic.BetaEnvironmentDeleteParams{}`.

```go
// Only if no sessions reference the environment
_, err = client.Beta.Environments.Delete(ctx, environment.ID, anthropic.BetaEnvironmentDeleteParams{})
if err != nil {
    panic(err)
}
```